Anyone who wants to trace the Zoom plugin's list of AI Companion endpoints back to its origin needs the document that the list was mirrored from. The plugin's rest-api reference, in Anthropic's knowledge-work-plugins repository, names that document under the heading "Canonical Source." It is an OpenAPI description in JSON, published on the Zoom API Hub at https://developers.zoom.us/api-hub/ai-companion/methods/endpoints.json, and it covers the Zoom AI Companion API.